An agent that moves between modes can do so on the Claude API without losing its prompt cache, provided the tool set never changes. State the mode in message content, or supply a tool for recording transitions. Swapping tools would discard everything cached, and even a different order has that effect, which is why sorting by name matters. The cause is render order: `tools` comes first, at position 0, so any difference there alters the whole prefix.